An assertion fails in the test suite of a tailoring shop's measurement assistant: the developer asked for 50 rows of Claude cost and received more than 50. The request went to `GET /v1/organizations/analytics/cost` with `limit=50` and a split by `token_type`.

In the beta Usage and Cost Analytics API, `limit` is the number of rows per page. It is 20 when omitted and cannot exceed 1,000. Splitting `/cost` by `cost_type` or `token_type` creates extra rows, and those are not counted against `limit`, so a page can be longer than the number requested.

The response is correct and the test should change. An upper bound of `limit` rows holds for `/v1/organizations/analytics/usage` and for unsplit `/cost` requests. Whether more data remains is read from `has_more`, with `next_page` giving the cursor.